A career changer, new to writing about stocks, has a heading for his first argument about a software company and a blank page under it. He does not know what to say first or how far to go.

In the initiating-coverage skill's report template, part of the equity-research plugin in Anthropic's anthropics/financial-services repository, each titled argument of the investment thesis is called a pillar. A pillar opens with a sentence containing a key statistic, and three paragraphs follow.

The first paragraph quantifies the market opportunity: current market size, growth drivers and the company's positioning. The second explains why the company will capture share, covering competitive advantages, go-to-market strategy, and early traction or proof points. The third gives the financial impact: revenue opportunity, margin profile and timeline. The template spells this out for Pillar 1 and asks for a similar structure in the later pillars.